**Causes of Claude Tag's "Claude can't work with you in this conversation" notice**

"Claude can't work with you in this conversation" is a Claude Tag notice shown in Slack channels shared across workspaces in an Enterprise Grid. A person's home workspace is the one Slack lists as the workspace on their account. Any of three causes can produce the notice:

* The sender's home workspace is paired to a different Claude organization.
* The sender isn't in any of your paired workspaces, and another Claude organization is paired to a workspace in the Grid.
* The sender isn't in any of your paired workspaces, and Slack doesn't report a home workspace for them.